Before letting Claude move a mouse or send keystrokes through the Claude API, prepare an isolated place for those actions to land, such as a container or a dedicated virtual machine holding minimal privileges. That sandbox is a requirement of computer use, not an optional extra. Supplying it falls to the developer, because computer use is a client-side tool whose desktop is run by the calling application.